A team lead defined a small Claude Code plugin catalog inline in settings rather than hosting it anywhere. Her administrator needs to approve that catalog and ban a different inline one, and he asks what the policy lists compare.

The type involved is the `settings` marketplace source, which has the fields `name`, `plugins`, and `owner`. It loads in `extraKnownMarketplaces`, and `claude plugin marketplace add` never produces it, so it is written by hand.

The two policy lists match it differently. In `strictKnownMarketplaces`, the allowlist, a `settings` entry allows a marketplace with the same `name` and identical `plugins`. If the team lead later changes her plugin list, the allowlist entry no longer matches until the administrator updates it. In `blockedMarketplaces`, the blocklist, a `settings` entry blocks by the same `name`, so banning the other catalog depends on its name matching.